A computer science student building a study-group video app for his capstone project has an idea to save a week: skip the server and have the Android app produce its own token for Zoom video. He wonders whether that shortcut fits recommended practice.

It does not, according to the Android Video SDK design guidance in the partner-built Zoom plugin for Claude, published in Anthropic's knowledge-work-plugins GitHub repository. The guidance reads: "Keep token creation strictly backend-side." The plugin's architecture shows how that works. The app's Session ViewModel/Controller calls a Token API, the Token API passes to a server-side JWT (JSON Web Token) signer, and the signer uses the Video SDK app credentials. In that arrangement the Android app has no direct link to the credentials. For the capstone, this means building a Token API and a signer on a server and having the session controller call that API.